**Revoking a Claude custom connector's permissions**

Disconnecting a custom connector in Claude's settings revokes the permissions that were granted to it. A custom connector links Claude to an external application through a remote MCP server and lets Claude interact with that application on the user's behalf. There's also a second place to revoke access: the security settings of the third-party service itself. Either route is available at any time.